**Why someone joined a Claude organization without approval**

A teammate who appears in a Claude Team or Enterprise organization with no admin sign-off may have come in through the invite link, which adds people automatically. Waiting occurs in two cases. At the seat limit, every link request is held for an admin. Holders of university addresses such as .ac.uk or .edu may, on some plans, also need approval. Apart from those university addresses, link joins are not governed by the organization's new member approval setting.